WebFetch, a Claude Code tool, changed how it handles claude.ai artifact links in version 2.1.286. It asks the same questions as the Artifact tool's read. While the session's network access is on, there is no artifact prompt; while it is off, there is one prompt per artifact. In addition, a yes from auto mode no longer counts where only the user can answer.